The choose-zoom-approach skill of the partner-built Zoom plugin tells Claude what its Zoom architecture advice should contain. Under the heading "What To Produce", it lists four items: one recommended path, the minimum supporting components, the hard constraints and tradeoffs, and the immediate next implementation step. The first item calls for a single recommended path.